**Q: Our team has been using Claude Cowork only for quick little chores and the payoff seems small. What would HubSpot's product leadership tell us to change?**

Kolin Koehl, Sr. Director of Product Management and GM of Service Hub at HubSpot, advised teams getting started with Claude Cowork to "Feed it your actual work." Koehl offered two examples: tell Cowork to run the weekly competitive analysis, and ask it to find pain points in customer interviews that the team may have missed. Koehl's warning in Anthropic's Q&A with HubSpot leaders fits the situation described: "If you only use Cowork for five-minute chores, you'll never feel the step-change in leverage."